**Q: My manager wants a rough number for the budget meeting. How much cheaper is Claude Haiku 5.5 than the Haiku 4.5 we run today?**

Anthropic's figure is that Claude Haiku 5.5 costs around 75% less to run than Claude Haiku 4.5, on average. Present it as Anthropic's approximate average, since a given workload may land elsewhere. Two details affect your own estimate. Claude Haiku 5.5 charges $0.10 per million input tokens and $0.50 per million output tokens for prompts under 100K tokens, but $0.50 and $2.50 for prompts over 100K tokens. Anthropic also says to expect the same text to use more tokens on Claude Haiku 5.5 than on Claude Haiku 4.5.